The morning after an update, a backend developer finds that her Claude Code requests to Sonnet return an error. Her shell profile has long carried an environment variable that turns the model's thinking off, and until now it caused no trouble.

Claude Code 2.1.354 marked this as a breaking change to the `sonnet` model name. That version added Sonnet 5.6 as the default Sonnet model on most plans and providers, and Sonnet 5.6 gives an error if `CLAUDE_CODE_EXTRA_BODY` sets thinking to `disabled` or to `between_tools`.

She has two ways out. She can drop the thinking setting from `CLAUDE_CODE_EXTRA_BODY` and use Sonnet 5.6. Or she can pin Sonnet 5.5, which accepts `between_tools`. A colleague who relies on `between_tools` would take the second route.